Marcus, a backend developer on a Claude Enterprise plan with the "Custom" role, keeps getting prompted when Claude Code calls a Jira tool. His administrator insists that the role grants the tool as "Always allow."

Claude Code adds one more layer. Managed Settings policies and connector permissions combine by most-restrictive, so a connector tool is callable without a prompt only when both allow it. The administrator should check the Managed Settings policy as well as the role.

One exception runs the other way. In Claude Code sessions in Claude Desktop that run locally or over SSH, a role's "Always ask" adds no confirmation. Unless the organization-wide tool policy is also "Always ask," Claude Code's own permission mode and saved rules decide, so a tool can run without asking. An administrator shouldn't count on a role-level "Always ask" alone to produce prompts in those sessions.